Grant money covers only a fixed amount of Claude API use each month for a nonprofit's volunteer-matching tool. Its developer currently checks the bill by hand and pulls the API key when the number gets close.

A workspace spend limit replaces that routine. A workspace is a separate area of an organization's usage on Claude Platform, and its spend limit caps monthly spending. In the Claude Console:

1. Go to `platform.claude.com/spending/spend-limits`.
2. Under **Workspace limits**, pick the workspace from the dropdown menu.
3. Next to **Monthly spend limit**, click **Set limit** or **Adjust limit**.

The cap can sit below the organization's limit but cannot raise it. The default workspace, which every organization has, is a special case: it cannot take a spend limit on Claude Platform on AWS or on Claude Models on Google Cloud (Anthropic managed).